A network error cuts a Claude Messages API stream short, and the client is left holding a fragment: keep it or drop it? For most requests the fragment is worth keeping, because a follow-up request can continue from it, a technique called capture-and-resume. For two kinds of request the answer is always to drop it and send the request once more, never to continue. Those are requests with structured outputs and requests with strict tools.